Why might one organization's Claude API calls hit "server overloaded" errors less often than another's at a busy hour? The API prioritizes one class of requests over all others, which helps minimize such errors even during peak times. That class is Priority Tier, one of the legacy service tiers. It is available solely to organizations with an existing capacity commitment, which keep it until their contract end date.